The `memo` skill of Anthropic's legal-clinic plugin (anthropics/claude-for-legal) includes a pedagogy check. Claude reads the supervisor guide for the relevant practice area and looks at its `pedagogy_posture` setting, which takes one of three values: `guide`, `assist` or `teach`. The guide is found at this path:

```
~/.claude/plugins/config/claude-for-legal/legal-clinic/guides/<practice-area>.md
```

When there is no guide, or a guide exists without a posture, the skill falls back to `guide`.